"Claude in Microsoft Foundry: Tool Integrations in Practice," a webinar on claude.com, includes a build of an agent for Claude in Microsoft Foundry hosted on Azure. The agent uses tool search to pick the right tool, searches the web and pulls in a document. It also calls an external tool through the MCP connector and returns a result shaped with structured outputs.